**Two-person startup, calling Claude Sonnet 5.6 through the Claude API. We want Claude to call our tools from code, and nobody here wants to babysit a runtime. Which route?**

Use Anthropic-managed programmatic tool calling. It is meant for developers on a supported platform and model who don't need to run their own execution environment, and Claude Sonnet 5.6 on the Claude API's Messages API qualifies. You enable it with a tool definition and operate no infrastructure.

Include the code execution tool at version `code_execution_20260120` or later. The feature is also available on Claude Platform on AWS, Claude Models on Google Cloud (Anthropic managed) and Microsoft Foundry (hosted on Anthropic). It is not available in Managed Agents, and Claude Haiku 4.5 accepts those tool versions but doesn't support programmatic tool calling.